# Lab exercise: save a generated chart to disk

**Objective.** Ask `claude-opus-5-6` to draw a chart with the code execution tool, then copy the image from Claude Platform to your machine with the Python SDK.

**Step 1: request the chart.**

```python
import anthropic

client = anthropic.Anthropic()

response = client.messages.create(
    model="claude-opus-5-6",
    max_tokens=4096,
    messages=[{"role": "user", "content": "Plot a sine wave with matplotlib and save it as wave.png"}],
    tools=[{"type": "code_execution_20250825", "name": "code_execution"}],
)
```

**Step 2: find the ID and download.** A file that Claude saves to its output directory, `$OUTPUT_DIR`, is reported by ID in the code execution tool result. The ID is nested: look for a `bash_code_execution_tool_result` item, confirm that its `content` has type `bash_code_execution_result`, and read `file_id` from each block in the inner `content` list. The Files API then supplies the name and the bytes through two separate calls.

```python
for item in response.content:
    if item.type != "bash_code_execution_tool_result":
        continue
    result = item.content
    if result.type != "bash_code_execution_result":
        continue
    for block in result.content:
        file_metadata = client.files.retrieve_metadata(block.file_id)
        file_content = client.files.download(block.file_id)
        file_content.write_to_file(file_metadata.filename)
```

**Check your understanding.**

*The loop finds no IDs. What is one cause?* Claude may have written the image outside `$OUTPUT_DIR`. Such files stay in the container and aren't returned.

*Will a second request see `wave.png`?* Not by default, since each request gets a new container. Passing back the container ID from the first response reuses that container, and you can then ask Claude to copy a misplaced file into `$OUTPUT_DIR`.